**Q: I assumed an MCP server sends a sampling request with tools as its own standalone message and the client replies to that message. Is that how version 2026-07-28 works?**

No. In Model Context Protocol version `2026-07-28`, the exchange travels inside the client's own request cycle. While processing a client request such as `tools/call`, the server answers with an `InputRequiredResult`, and the tool-enabled `sampling/createMessage` request sits in that result's `inputRequests`. The client forwards it to the LLM, then retries its request and places the LLM's result in `inputResponses`. So server-to-client traffic goes in `InputRequiredResult.inputRequests`, and client-to-server traffic goes in `inputResponses` on the retry. The client must have declared `sampling.tools` before a server includes tools. Sampling is also deprecated in this version, so new implementations SHOULD NOT adopt it.